**Decision guide: which reference answers your Claude Haiku 4.5 question?**

Four references answer four different questions about Claude Haiku 4.5, Anthropic's legacy Haiku model. Match the question to the reference.

**If you want to know how the model was evaluated for safety,** open its system card at https://www.anthropic.com/claude-haiku-4-5-system-card. The card covers safety evaluations and deployment decisions for Claude Haiku 4.5.

**If you want to read the instructions the model runs with in Anthropic's own apps,** you need the system prompt, which is a different thing despite the similar name. The system prompts release notes in the Claude Platform documentation contain the prompt that Claude Haiku 4.5 uses on claude.ai and the Claude apps.

**If you are asking how long the model will remain available,** go to Model deprecations. That page covers every Claude model and states each one's lifecycle status and retirement commitment. For Claude Haiku 4.5, the status is Active (legacy), and retirement will not happen before October 15, 2026.

**If you are estimating spend,** use the Pricing page, which is the complete price list for Claude models. Besides base rates, it covers the Batch API discount and prompt caching rates. Claude Haiku 4.5 has base rates of $1 input and $5 output per million tokens.

| Question | Reference |
| :---- | :---- |
| What safety evaluations were done? | System card |
| What prompt does it use on claude.ai? | System prompts release notes |
| What is the retirement commitment? | Model deprecations |
| What do batches and caching cost? | Pricing |